`store.migrate_grant_to` (`CMA_STORE__MIGRATE_GRANT_TO`) names the database role that self-hosted Claude Managed Agents servers use, for the case where a different role runs the server's `migrate` command. Each migration then grants the servers' role the privileges that it needs. The setting has no default and applies only with `store.backend: postgres`. On Kubernetes, operators set the Helm chart's `migrate.grantTo` value instead.